**Q: I don't write code, I just use Claude in the browser. Someone said I can now pick how hard Claude works on an answer, and that it isn't limited to certain plans. True?**

That's true on both counts. Alongside Claude Opus 4.8, Anthropic added a control in claude.ai and in Cowork that lets you choose how much effort Claude puts into a response. It sits next to the model selector, the place where you pick which Claude model to use.

Anthropic's changelog entry for Opus 4.8 states that the control is available on all plans, so access does not depend on which plan you have. You make the choice in the interface itself, in either claude.ai or Cowork.